A 7-category framework from the launch-review skill is available in Anthropic's product-legal plugin, but it is the fallback. During setup, the cold-start-interview skill directs Claude to prefer whatever categories the company already checks launches against, as found in its seed review documents and interview answers, and to offer the seven only when the company has no categories. The resulting list is written into the practice profile under the heading Review framework.